**Q: If I just open Claude Cowork and start a task, I'm getting Claude Fable 5 automatically, right?**

No. Claude Fable 5 isn't the default model in Claude Cowork, Anthropic's agentic AI system for knowledge work, and you need to select it yourself. As of Anthropic's article "Working with Claude Fable 5 in Claude Cowork," published July 16, 2026, the default was Claude Sonnet 5. Anthropic tied that statement to the time of publication. The same article called Claude Sonnet 5 the right choice for everyday tasks that you would handle yourself in quick passes.